`claude_meetings`, a `product` value on the Claude API's beta endpoint `GET /v1/organizations/analytics/usage`, covers work that Claude Meetings runs for the organization rather than for a user account. It is not a complete count. Some of that work is reported under `claude_code`, including work from before the organization's reports began to show `claude_meetings`. Other Claude Meetings usage, such as Claude using a member's connectors in a meeting, is reported as that member's own usage and not under `claude_meetings`.